**Getting a snake case tool name and a parameter list out of Java code**

Say you want Claude to be offered a tool called `find_order` that takes a parameter `orderId`. With the Anthropic Java SDK you can express both in one class: name it `FindOrder` and give it an `orderId` field.

```java
static class FindOrder {
    public String orderId;
}
```

The SDK reads the shape of the class and derives the tool from it, converting the name to snake case and treating each field as a parameter. Any Java class can serve, provided that it is top-level or a `static` nested class and not a non-static inner class.